**Q: We're moving our self-hosted Claude Managed Agents server to another inference provider. If the new one lacks something, the server will throw an error and tell us, right?**

Not reliably. Several features of self-hosted Claude Managed Agents depend on the inference provider (the service answering your server's model calls), and a missing feature doesn't always produce an error. An unsupported web tool, for example, is silently absent at run time. After a move away from `anthropic`, an existing agent's pinned region is ignored without warning.

Compare feature support before you pick a provider or switch to one, rather than waiting for failures afterward. Support can also differ by model and by region, so read the provider's own documentation as well.